**Adding one repository to a Claude Tag Bundle without losing the others**

To give a Bundle write access to `acme/billing` while it already holds `acme/api` and `acme/web`, send all three names:

```json
{"repositories": ["acme/api", "acme/web", "acme/billing"]}
```

Sending only the new name would drop the other two, and a stale local copy would drop anything added through claude.ai since it was saved. Read the current list with Get Bundle Repositories and merge before writing. The removal of omitted entries is how Update Bundle Repositories works in the Claude Tag API (beta, for Claude Enterprise organizations only), and it applies to each list that the request sends.